# Tabletop exercise: every attestation shows the same notice

**Setup.** Lena, an Owner, opens the Security posture page in claude.ai. Each attestation (a value saved on a control) displays "This attestation may have a comment that couldn't be loaded." The facilitator reads the rounds aloud, and the group chooses a move.

**Round 1: What does the notice prove?** Very little about any single attestation. It is shown on all of them, including those that never had a comment. Lena's role explains nothing either, as the message is independent of role and can reach an Owner.

**Round 2: What is the first move?** Lena reloads the page and tries again. A player who proposes clearing an attestation loses the round. Clearing deletes whatever comment is attached, with no undo, and the notice might still be on every attestation afterward.

**Round 3: The notice survives the reload.** Clearing is still off the table. Lena contacts the Anthropic account team and asks Marco, who can also attest, whether his page shows the notice.

**Round 4a: Marco's page is clean.** This fits the cause in which the comments failed to load for Lena in particular. A reload can end the message in that situation, and other members might never see it.

**Round 4b: Marco sees it too.** This fits the cause in which one stored comment cannot load. All of an organization's comments are loaded together, so a single failure puts the notice in front of every member. Reloading might not help, and the page gives no hint about which comment is at fault.